**Getting more than 20 profiles per request**

Diego, a data analyst at a furniture retailer, exports his organization's user profiles from the Claude API into a warehouse table. Each call returns 20 rows, and the export makes far more requests than he would like. He wonders whether he can ask for 500 at once.

The page size on the beta List User Profiles endpoint, `GET /v1/user_profiles`, is set by the optional `limit` query parameter. It is the maximum number of profiles to return, accepts values from 1 to 100, and defaults to 20, which explains what Diego sees. A value of 500 is out of range, so 100 is the largest he can request:

```bash
curl "https://api.anthropic.com/v1/user_profiles?limit=100" \
    -H 'anthropic-version: 2026-10-21' \
    -H "Authorization: Bearer $ANTHROPIC_API_KEY"
```

For anything beyond one page, he passes the response's `next_page` cursor as the `page` parameter.